The launch-your-agent skill for Claude Code handles credentials (an API key, connector token or webhook) by the rule "heads-up early, hand over late". Once a credential is inevitable for the Claude Managed Agents build, it tells the founder where to get it and stages everything keyless meanwhile. At handover it checks the shell environment first. If the key is absent, it pre-creates `my-agent/.env` (chmod 600, gitignored), and the founder either pastes the key there or exports it in their own terminal. The one hard rule is never into chat, and a key that touches a transcript is rotated.